**Shipping or improving a single request**

A single Messages API request to Claude is ready to ship when its outputs match the developer's written definition of a good result. At that point the developer ships it and stops there. Where the outputs miss, the next move is to improve three parts of the request: its instructions, the reference articles it carries, and its examples. That work comes before moving up to a workflow, which is several requests run in an order set by code.